Two analysts at a recipe-sharing startup bring conflicting reports to the same meeting. One says usage is booming; the other says it is flat. It turns out one counted anyone who opened a page, and the other counted only people who saved a recipe.

The metrics-review skill in Anthropic's product-management plugin, published in the knowledge-work-plugins repository, addresses this disagreement. It defines DAU, WAU and MAU (daily, weekly and monthly active users) as the unique users who perform a qualifying action in a day, week or month. The key decision is what counts as "active": a login, a page view or a core action. The skill says to define this carefully because "different definitions tell different stories." The analysts need to agree on one qualifying action before comparing their numbers.